The diff review template is a file belonging to the playground skill, located at `plugins/playground/skills/playground/templates/diff-review.md` in the anthropics/claude-plugins-official repository. The skill builds playgrounds, which are self-contained interactive HTML files. This template is meant for playgrounds about reviewing code diffs, such as git commits, pull requests and code changes, and it provides for interactive line-by-line commenting so that a reviewer can give feedback.